A new dispute lands on a general counsel's desk, and she asks Claude to go through the list of withheld documents before the case has been set up. The privilege-log-review skill in Anthropic's claude-for-legal repository (litigation-legal plugin) has an unbypassable conflicts gate at this point. Before reviewing a privilege log, it checks this file for the matter slug, the matter's short identifier:

```
~/.claude/plugins/config/claude-for-legal/litigation-legal/matters/_log.yaml
```

If the matter is not there, the skill refuses and routes her to intake:

```
/litigation-legal:matter-intake
```

Running intake first means that the conflicts check runs and the matter workspace is set up. The skill gives two reasons for refusing: the conflicts check is the gate, and a privilege log review is work product that needs to live in the matter file.